**Q: Total prize value for the Claude 4 Invite Sweepstakes?**

The Official Rules of the 2025 Claude 4 Invite Sweepstakes, run by Anthropic, PBC, stated a total prize value of approximately $40,000. That figure was given for the promotion as a whole, and no single winner received that amount. The individual prize was a four-month subscription to the Claude Max 5x Plan, valued at approximately $400, and it was limited to one per person. Winners were not permitted to substitute the subscription for another prize or transfer it to someone else.